About $0.17 USD was the lowest cost among four effort policies that Anthropic worked out for Claude Opus 5.5 on its SWE-bench Pro subset, and it came with a 96.4% to 97.5% solve rate across run pairings. The other policies cost more: about $0.24 USD for `medium` followed by `high` on failures (96.0% to 97.1%), $0.29 USD for everything at `high` (94.8% to 95.8%), and $0.31 USD for `high` retried on its own failures (96.9%). The cheapest policy was escalation from `low` effort, with only the unsolved tasks sent to `high`.